Either a stored secret or an access token obtained with that secret gets added to Claude's outgoing HTTPS request when the target host is covered by a credential in an attached Bundle. If Claude runs `curl` against `billing.example.com` from a Slack channel whose Bundle has a credential for that host, the request is allowed and authenticated by Claude Tag. Claude Enterprise organizations add such Bundle credentials through the Claude Tag API, which is in beta and not offered to other organizations.